If mods (plugins that change how Claude Code looks and behaves) still load on Claude Code v2.1.287 or later even though an early-access environment variable is set to `0`, the reason is that these versions no longer read that variable. Its value has no effect on whether mods run, so the leftover entry should be deleted. The variable is `CLAUDE_CODE_ENABLE_FUNCTION_HOOKS`.